**`/code-review` with no target on a stacked branch**

Running `/code-review` without a target in Claude Code changed in version 2.1.347 (December 14, 2026) for people who work with a Graphite or git-town stack of branches. From that release, the bare command reviewed only the branch you are currently on, not the rest of the stack. To cover the entire stack, give the command an explicit target:

```
/code-review origin/main...HEAD plus uncommitted changes
```